**Weighing a skill's benefit against its overhead in Claude Code**

A skill may raise the pass rate on your test cases while also using more tokens and more time, and judging that trade requires all three figures for both conditions. The skill-creator plugin for Claude Code gathers them by aggregating its with-skill runs and its without-skill runs. Look for the combined pass rate, time and token numbers in `benchmark.json`.